**`zoom` triggers and how to prompt for it**

The `zoom` action in Claude API computer use inspects one region of the screen at full resolution. Claude, with toolset-capable models such as Claude Opus 5.5, calls it when asked about small text or specific UI elements that can't be read at the screenshot's default resolution. Examples include file names in a sidebar, status-bar text, tab titles, button labels and line numbers. When Claude doesn't zoom and you expected it to, rephrase the request to target a particular region or element instead of the whole screen.